**Handover memo: administering our Claude account while I'm away**

You're covering our organization on Claude Models on Google Cloud (Anthropic managed). Four tasks are likely to come up.

**Someone asks where the invoice is.** Anthropic sends none. It meters our usage and reports it to Google Cloud as Claude Consumption Units at $0.01 USD apiece. Billing runs through Google Cloud Marketplace, so point people to the Google Cloud bill.

**Someone wants numbers.** The Claude Console has **Usage** and **Cost** pages, and the Usage and Cost Analytics API (beta) lets you query usage and cost data. Rate limits appear at `platform.claude.com/spending/rate-limits`, and scripts can read them with the Rate Limits API.

**Someone wants a tighter budget.** Limits below our usage tier's cap are set at `platform.claude.com/spending/spend-limits`.

- **Monthly spend limit** applies to the entire organization. While unset, it shows the tier's cap, or **No limit set** for a tier without one.
- Individual workspaces can be limited, with the Default Workspace as the exception.
- A limit requires at least one recipient for spend limit emails. The Console will ask if the list is empty.

**Someone needs higher limits.** We can use the Console form because we don't have HIPAA readiness, zero data retention (ZDR), or customer-managed encryption keys (CMEK). An organization with any of those goes to its Anthropic account representative or sales.

1. Open **Rate limits** and click **Request higher limits** at the top right.
2. Complete all the fields. **Contact email** holds one address, so use yours.
3. Click **Send request**.

Anthropic Support reviews the request and answers at that address. The organization gets one request per 24 hours, so collect needs from all teams before sending.